OpenSSL 1.1.1 or later is needed to generate certificates in the Docker quickstart for an Anthropic MCP tunnel, since the commands rely on the `-addext` option. Docker and Docker Compose must also be installed. On a machine that has only the v1 `docker-compose` and lacks the v2 `docker compose`, Claude is directed to proceed with v1 and let the user know. These requirements are tested by running `docker --version && docker compose version && openssl version`, the preflight of the mcp-tunnels plugin's `/create-docker-mcp-tunnel` command.